The Claude Code admin settings console, at https://claude.ai/admin-settings/claude-code, holds organization-wide toggles for Team and Enterprise plans. **Desktop** controls whether users can access Claude Code in the Claude Desktop app. **Cloud sessions** enables or disables cloud sessions, and **Remote Control** does the same for the Remote Control feature. A **Mobile simulators** toggle may also appear; where it does, it turns off the iOS Simulator pane and Claude's simulator tools for the organization.